**After merging two teams' tool lists, our `create_ticket` tool went silent. Where do I look?**

*Claude API tool use. There is no error. Claude just never calls it.*

A tool that Claude never calls has two likely causes: a tool name collision or an overly generic schema. Since you just combined lists, start with the collision. Go through the whole tool list and check whether any name appears twice.

If every name is unique, examine the schema. A `create_ticket` tool that accepts one vague field such as `data` says little about its purpose. Add `input_examples` to the tool, meaning sample inputs such as a realistic title and priority, so that the intended use becomes concrete.